A travel-booking assistant built by Mei sometimes needs a one-off hint, such as "the sale ends tonight." She currently deletes the hint from history afterward so it doesn't linger.

The beta Messages API handles this with `clear_at`, a field permitted only on `role: "system"` messages. It sets how long the message's text stays in front of the model:

```json
{"role": "system", "content": "The sale ends tonight.", "clear_at": "next_user_message"}
```

With `"next_user_message"`, the text renders only for the user turn it follows. Once a later `role: "user"` message exists in `messages`, the model no longer sees it. Mei should stop deleting the entry: it stays in the array and is sent unchanged. The default, `"never"`, renders the text on every request that includes the message, which suits standing instructions.